A property management company wants a person to approve each contractor dispatch made by its maintenance agent. The agent runs on Claude Managed Agents (beta), and dispatching is a custom tool, a function that the company's client executes. The service image still has Python 3.10 and an `anthropic` package pinned below 2.19.0.

Both have to move before the developer adopts Anthropic's reference custom tool loop, the recommended base when real users depend on the client and a call can need approval. The loop needs Python 3.11 or later. It also needs `anthropic` 2.19.0 or later, because 2.19.0 is the first release of the Python SDK with permission policies on custom tools.

After switching the image to a newer interpreter, the developer raises the pin:

```bash
pip install "anthropic>=2.19.0"
```